A retiring colleague left Dmitri a lab data pipeline written in three languages, two of which he has never used. He must add a new instrument's output format, and he can't tell which parts of the system would have to change.

Claude Code suits this job. It uses Claude models to understand code and reason about tasks. In Claude Code, Claude can read code in any language, understand how components connect and figure out what needs to change to accomplish a goal. For a complex task, it breaks the work into steps, executes them and adjusts based on what it learns.

Dmitri runs `claude` in the pipeline's directory and states the goal: "Add support for the new spectrometer's output format." Working out the steps and revising them as it reads more of the code is left to Claude.